**The Write check inside `capture_message_content`**

`capture_message_content`, a Python helper in the Claude Cookbook chief of staff notebook (September 2025), picks Write tool calls out of a Claude Agent SDK message stream. For every block in `msg.content` it requires `block.type == "tool_use"`, `block.name == "Write"` and a dict in `block.input`, then reads the `content` and `file_path` keys. Attribute access is guarded with `hasattr`.

```python
for block in msg.content:
    if hasattr(block, "type") and block.type == "tool_use":
        if hasattr(block, "name") and block.name == "Write":
            if hasattr(block, "input") and isinstance(block.input, dict):
                if "content" in block.input:
                    write_tool_content.append(block.input["content"])
                if "file_path" in block.input:
                    write_tool_paths.append(block.input["file_path"])
```